**Can your Claude Code model ask another model for guidance?**

A Claude Code session whose main model is Opus 4.6 or newer, Sonnet 4.6 or newer, Haiku 4.5, Haiku 5.5, or Fable can have Claude consult a second model during a task. With any other main model that ability is unsupported, and launching with the `--advisor` flag then exits with an error, except in a background session, which starts without it. The list is the main-model requirement for the advisor tool, which is deprecated.